Claude Platform on AWS, Claude Models on Google Cloud, Claude in Microsoft Foundry and Amazon Bedrock are cloud platforms through which code can call Claude. On each of them, code authenticates with that platform's own credentials. CLI sign-in, Workload Identity Federation, App Attest and Developer API keys are the methods described for accounts and organizations in the Claude Console (`platform.claude.com`).